OpusClip's call intelligence workflow, built with Claude Code, sends findings from sales calls to other teams, Anthropic's case study reports. Feature requests surface with exact customer quotes and deal sizes attached and are automatically mapped to Linear tickets. Product marketing receives competitive intelligence from calls it was never on, and the BDR (business development representative) team gets ICP (ideal customer profile) patterns. Franz-Josef Schrepf, Head of Enterprise Revenue and Partnerships, said Claude also gives him his top 10 decisions for the week, topics for 1-on-1s, and cross-functional updates.